Mei, an IT administrator at a design studio, wants the sessions launched from a shared server to run confined. She guessed at a command-line switch for it, and the server exited with code 1.

The feature she needs is Claude Code's sandboxing, and for Remote Control it is turned on in settings. The `claude remote-control` command, which starts the Remote Control server, does not accept `--sandbox`; the flag was removed from it in v2.1.300 and now produces:

```text
Error: --sandbox is not supported by claude remote-control. The flag had no effect and was removed. To sandbox sessions, set sandbox.enabled to true in settings.
```

Mei removes `--sandbox` from the command, sets `sandbox.enabled` to `true` in a Claude Code settings file, and runs `claude remote-control` again. That setting sandboxes the sessions the server starts.